**Fixing `Single sign-on authorization needed` with `gh auth refresh`**

`gh auth refresh` is the GitHub CLI command that clears the `Single sign-on authorization needed` warning in Claude Code's `/install-github-app` wizard. The warning means your `gh` token isn't yet authorized for an organization that enforces SAML single sign-on. Re-authorize the login with the `repo` and `workflow` scopes:

```bash
gh auth refresh -h github.com -s repo,workflow
```

When GitHub prompts for single sign-on, authorize the organization. Then run `/install-github-app` in Claude Code again. A personal access token in `GH_TOKEN` is authorized differently, through **Configure SSO** at github.com/settings/tokens.